**Bug report: only some of Claude's bash commands take effect**

*Setup.* An application calls `claude-opus-5-6` through the Claude API with the bash tool (`bash_20250124`). It runs each command that Claude requests and sends back the output.

*Observed.* A response arrived with `stop_reason: "tool_use"` and three `tool_use` blocks, each with its own `id` and `"name": "bash"`. Their inputs were:

```json
{"command": "mkdir reports"}
{"command": "cd reports"}
{"command": "touch summary.txt"}
```

One build of the handler ran only `mkdir`. A later build ran all three concurrently in separate shells, and `summary.txt` landed outside `reports`.

*First cause.* The handler stopped at the first `tool_use` block. Claude can return several of them in a single response, and every one carries an `input.command` for the application to run.

*Second cause.* Separate shells share no working directory. The bash tool expects one bash process that stays alive across tool calls, so that the working directory, environment variables and created files are still there for the next command. Concurrency adds a further problem: `cd reports` depends on `mkdir reports` having finished.

*Fix.*

1. Collect all of the bash `tool_use` blocks in the response.
2. Run their commands in the order given, inside the one persistent session.
3. Capture stdout and stderr together for each command and put that output in a `tool_result` block.
4. Send all of the results in one `user` message instead of one message per command.

*Verification.* Replay the three inputs and confirm that `reports/summary.txt` exists. Keep the session open afterward, since Claude's next reply may request another command in that session, or it may be a text answer.